**One repository menu instead of two for a scheduled task**

A second menu could once show up beneath the repository menu when someone edited a scheduled task in Claude Code on the web. The December 3, 2026 release, Claude Code 2.1.336, did away with it by putting the repositories that belong to the task at the top of the repository menu itself. The change concerned editing a scheduled task's GitHub trigger.